**I put `"onFailure": "block"` on all my Claude Code hooks, so I figure they all fail closed now, including my `Stop` hook and the async ones. Correct?**

Not those. The `onFailure` field (v2.1.295 or later, v2.1.328 or later for `mcp_tool` hooks) has no effect on two groups of hooks.

The first group is `Stop`, `SubagentStop`, `TaskCompleted`, and `TeammateIdle`. Elsewhere, `"block"` generally makes a failure act like exit code 2. On these four events, exit code 2 sends Claude back to keep working, and Claude can't repair a hook that won't run.

The second group is background command hooks, meaning command hooks that set `async` or `asyncRewake`. Adding the field to them changes nothing.